**Q: We already push Claude Code policy to Windows machines through the registry. Can Claude Code running in WSL use that too, so I don't maintain a second copy?**

Yes. The managed setting `wslInheritsWindowsSettings` makes Claude Code on WSL read managed settings from the Windows policy chain. HKLM and the Windows managed settings file take priority over `/etc/claude-code`, and HKCU ranks below it.

```json
{
  "wslInheritsWindowsSettings": true
}
```

Placement matters. Claude Code honors the key in only two places: the HKLM registry key, or a managed settings file or drop-in under `C:\Program Files\ClaudeCode\`. Writing to either one requires Windows admin rights. Setting the key in `/etc/claude-code` does not turn the chain on.